A sports statistics site has Claude agents audit season data files and other agents double-check them. The auditors have saved results and error handling, but the checkers were bolted on separately, so one checker's crash loses everything.

Anthropic's orchestration mode example for the Claude API (Python SDK, `claude-opus-5-6`) sends both kinds of agent through one function:

```python
def run_one(prompt: str) -> str:
    try:
        return journaled(prompt, lambda: run_subagent(model, prompt))
    except Exception as error:
        return f"(subagent failed: {type(error).__name__}: {error})"
```

`run_subagent` is a small nested agent loop. `journaled` looks up the prompt's SHA-256 in a local JSON file and returns a recorded result if one exists, so a rerun recomputes only unfinished prompts. An exception becomes an error string in that slot and the run continues. The journal deduplicates across runs, not within one wave.